Marisol runs a garden center, and every spring she wonders whether her reorder quantities should follow last month's sales or the busier months ahead. She also wants to know whether a bumped-up quantity came from her records or from somebody's guess.

Anthropic's Small Business plugin, in the GitHub repository anthropics/knowledge-work-plugins, addresses this in its inventory-planner skill. That skill includes a file of seasonality guidance for Claude at `small-business/skills/inventory-planner/reference/seasonality.md`. The file opens by stating its scope: "When to adjust for the season, when to ask instead, and how to say which you did."

For Marisol, that means three things. Claude is told to compute a seasonal adjustment only with at least 400 days of sales history, to ask her for a rough multiple when there is less, and to label the buy list so she can tell an owner estimate from a computed figure.